**A batch that won't create, with one request named in the error**

Submitting a batch to the Claude API returns a 400 error that points at one specific request, and the batch isn't created. If a `server-side-fallback` beta is in use, check whether the named request asks for fallback models. The same mistake made without that beta surfaces later, as an errored result for that request. Both symptoms trace to the `fallbacks` setting, which batches don't take.